Marketo, Pardot and Mailchimp are the three alternatives that the marketing plugin in the GitHub repository anthropics/knowledge-work-plugins names for teams whose automation platform is not HubSpot. HubSpot is the one with an MCP server included in this Anthropic plugin. All four products sit in the same connector category, Marketing automation, written in plugin files as the placeholder `~~marketing automation`.